To end up with a file at `prototype/index.html` that opens in a browser, moves between screens on click, shows realistic data and contains nothing outside your design system, point Claude Cowork at the folder holding your spec, tokens and library, then paste in this recommended prompt: "Build a clickable HTML prototype of the flow in this folder using only components from our design system library. Wire up the navigation, use realistic placeholder data, and write it to prototype/index.html so I can click through in a browser."